**Bug report: only the first of several tool calls was answered**

**Context.** An inventory assistant used the Claude Messages API through the Python SDK on `claude-sonnet-5-6`, with one client tool named `check_stock`. The request set no `tool_choice`, so it ran with the default type, `auto`, where the model decides whether to call a tool. The other types are `any` (some provided tool must be called), `tool` (the named tool must be called) and `none` (no calls). Claude Sonnet 5.6 returns a 400 error for `any` and `tool`.

**Faulty code.**

```python
call = next(b for b in response.content if b.type == "tool_use")
results = [{"type": "tool_result", "tool_use_id": call.id,
            "content": check_stock(**call.input)}]
```

**Cause.** A shopper asked about three products, and the response held three `tool_use` blocks. A `stop_reason` of `tool_use` means one or more such blocks, each with its own unique `id`, a tool `name` and an `input` object. Parallel tool use is active unless it is switched off, and `next()` dropped two calls.

**Fix.** Every block gets executed and answered. The follow-up request adds the unmodified assistant `content`, then one `user` message with a `tool_result` per block:

```python
results = [
    {"type": "tool_result", "tool_use_id": b.id,
     "content": check_stock(**b.input)}
    for b in response.content if b.type == "tool_use"
]
messages.append({"role": "assistant", "content": response.content})
messages.append({"role": "user", "content": results})
```

**Alternative considered.** This setting limits Claude Sonnet 5.6 to no more than one call per response:

```json
{ "tool_choice": { "type": "auto", "disable_parallel_tool_use": true } }
```

The team kept parallel calls, because the corrected handler deals with any number of blocks.